The Zoom Meeting SDK, as described in the Embed Meetings guide of the Zoom plugin in Anthropic's knowledge-work-plugins repository, offers different view options per platform. On the web there are two: Component View and Client View. The other three platforms in the guide's table, iOS, Android and Desktop, are each listed with a Native SDK rather than a choice between web views.